**Adversarial verification in the Claude orchestration mode example**

Adversarial verification means assigning an agent to knock down another agent's result. In Anthropic's Python orchestration mode example for the Claude API, every verifier subagent is told to re-derive the claims from the underlying source instead of trusting the result it was handed, and to default to refuted when uncertain. The prompt built by `verify_prompt_for` opens with these strings:

```python
"Adversarially verify the subagent result below: try to REFUTE it. Re-derive the "
"claims yourself with bash rather than trusting the result, and look for evidence "
"that contradicts them. Default to refuted if uncertain. Call report_findings with "
"summary 'refuted: <why>' or 'confirmed: <why>', citing the file:line or command "
"output that decided it.\n\n"
```